A developer who wants Claude to understand an existing codebase can give Claude the repository itself as context. The developer picks a repository from a list and attaches it either to a chat or to a project, and Claude then draws on that code when helping with software development work. The feature that provides this direct connection between GitHub repositories and Claude is called the GitHub integration.